# Keep or replace: two paths for an `agents/setup.sh` installation

Some users set up the `docker/` or `docker-memory/` self-hosted sandbox demos of anthropics/claude-quickstarts earlier with `agents/setup.sh` and have `CLAUDE_*_ID` lines in `.env`. The demos now create resources with `ant apply`, which records IDs in the lockfile `claude-lock.json`. That command can't adopt the older resources, so these users choose between two paths.

| | Keep the old resources | Start fresh |
|---|---|---|
| Resources | Continue using them | Archive them in the Console, then run `ant apply .` |
| Environment | `start.sh` still honors `CLAUDE_ENVIRONMENT_ID` | A new environment is created |
| Environment key | The existing key keeps working | Mint a key for the new environment |
| IDs for `sessions create` | Read the agent and store IDs from `.env` | Read them from `claude-lock.json` |

The new key matters on the fresh path. The host poller authenticates with the environment key, and it gets a 401 when that key doesn't belong to the environment in `claude-lock.json`. A 401 has one other listed cause: `ANTHROPIC_BASE_URL` in `.env` points at a different API host than `ant apply` used. Comparing it with `origin.base_url` in the lockfile settles that question.

One `docker-memory/` error has no local remedy. That demo attaches its memory store with `--resource` on `ant beta:sessions create`. If the call returns 400 `resources are not supported with self-hosted environments`, the demos' runbook attributes it to the org, which doesn't have memory on self-hosted environments enabled yet.